An agent may still be partway through its turn when a Rust client for Claude Managed Agents (beta) stops receiving session events. Two things can cause this: the event stream ends early, or a read returns an error. Code that treats either one as completion can miss the rest of the turn, so it should reconnect. Both cases show up at the call to `try_next()`.

```rust
match stream.try_next().await {
    Ok(Some(event)) => { /* handle it */ }
    Ok(None) => { /* stream ended, turn may be unfinished */ }
    Err(error) => { /* read failed, turn may be unfinished */ }
}
```